Taking a User out of an RBAC Group with the Claude API calls for a `DELETE` request whose path names the group first and ends with the User's ID:

```
DELETE /v1/organizations/rbac_groups/{rbac_group_id}/members/{user_id}
```

If the group's source type is `"scim"`, meaning that an identity provider provisioned it, the API cannot alter its membership, and that rules out removing a User this way. The beta endpoint that handles the removal is named Remove RBAC Group Member.